# How MCP proposals moved from issues to pull requests

A SEP is a numbered proposal in the Model Context Protocol (MCP) project. The way SEPs are written and reviewed was itself settled by a proposal, SEP-1850, titled "PR-Based SEP Workflow". Its type is Process. It was created on 2025-11-20 and accepted on 2025-11-28, when a vote held in Discord came out at 8 Yes, 0 No and 0 Absent.

Before that decision, SEPs were handled through GitHub Issues. SEP-1850 named four weaknesses of that arrangement. First, the content of a proposal was dispersed across issues, linked documents and pull requests, which made review and archival difficult. Second, long-form specifications kept in issue bodies were awkward to edit iteratively and awkward for several contributors to work on together. Third, GitHub issues did not offer the version control that Git-managed files have. Fourth, there were no clear mechanisms for tracking status transitions or for keeping different sources of truth consistent.

SEP-1850 replaced the issue-based process with a workflow built on pull requests. Proposals became markdown files stored in the `seps/` directory of the MCP specification repository, and this file-based approach was established as the canonical way to author, review and accept SEPs.

The proposal has since reached Final status, which affects how it should be read. It is preserved as a historical record of the design as accepted, so changes made to the protocol after finalization do not appear in it. Authoritative requirements come from the current MCP specification and its changelog.